When a Zoom Contact Center web integration needs debugging, the logic is not the place to begin. Its Content Security Policy (CSP) settings and its allow-list settings should be validated beforehand. This ordering is a hard guardrail, the last of four listed, in the contact-center/web skill that ships with the partner-built Zoom plugin for Claude in Anthropic's knowledge-work-plugins GitHub repository.